**Q: What do I substitute for `<database>` and `<role>` when creating the restore database for self-hosted Claude Managed Agents on Kubernetes, and who runs the statement?**

Both values come from your connection string in the server values file. Look at `migrate.database.url` first. When that key isn't set, take the string from `database.url`.

A database administrator runs the statement while connected to the `postgres` database:

```sql
CREATE DATABASE <database>_restored OWNER <role>;
```

This creates the second database that the backup gets loaded into, owned by the role from the connection string. Any PostgreSQL role can connect to a new database, so repeat your current database's `CONNECT` restrictions and default privileges right away if it has them.